`plugin.json` is a plugin's manifest file, stored at `.claude-plugin/plugin.json`. It is optional: without it, Claude Code auto-discovers components from the directory layout. If a plugin does include the manifest and fails to load through the Claude Agent SDK, validate the file and make sure its JSON syntax is correct. A failed load shows up as the plugin missing from the init message's `plugins` list.